If `terraform state show` fails until the first apply after a provider change, or an older provider cannot read state written by a newer one, a schema `Version` bump can be the cause, since every such bump produces both effects. For the Anthropic Terraform provider, neither effect blocks a pull request that migrates existing state along with its breaking change. Nor does the need for users to edit their configuration. REVIEW.md in anthropics/terraform-provider-anthropic accepts all three under its allowed case of a break that comes with a state migration.